**Q: I run the gateway in front of our MCP servers. Do I have to block requests with bad or missing MCP headers, or is that the server's job?**

For these cases, the obligation sits with the server. MCP SEP-2243 (created 2026-02-04), which mirrors JSON-RPC body fields into HTTP headers on the Streamable HTTP transport, separates the two roles for malformed Base64 header values (bad padding or invalid characters) and for headers such as `Mcp-Name` or `Mcp-Param-Region` that are missing although the body has the value. The server MUST reject with HTTP 400 plus the `HeaderMismatch` JSON-RPC error code, `-32001` in the SEP and `-32020` in the current specification. Your gateway, as an intermediary, MAY reject with a 400 status code, and that rejection is optional.